**Troubleshooting: some batch requests produced no text (Go SDK)**

*Symptom.* A Go program reads results from the Claude Message Batches API, which runs Messages API requests asynchronously, and certain requests show no output.

*Find the outcome type.* In the Anthropic Go SDK, `result.Result.AsAny()` yields `anthropic.MessageBatchSucceededResult`, `anthropic.MessageBatchErroredResult`, `anthropic.MessageBatchCanceledResult` or `anthropic.MessageBatchExpiredResult`. A program that handles only the first type drops the other three silently. For a `result` taken from the results stream, log every case:

```go
switch r := result.Result.AsAny().(type) {
case anthropic.MessageBatchSucceededResult:
    for _, block := range r.Message.Content {
        if text, ok := block.AsAny().(anthropic.TextBlock); ok {
            fmt.Println(result.CustomID, text.Text)
        }
    }
case anthropic.MessageBatchErroredResult:
    fmt.Println(result.CustomID, r.Error.Error.Type, r.Error.Error.Message)
case anthropic.MessageBatchCanceledResult:
    fmt.Println(result.CustomID, "canceled")
case anthropic.MessageBatchExpiredResult:
    fmt.Println(result.CustomID, "expired")
}
```

*If the result succeeded,* check how the text is extracted. The response sits in `r.Message`, and the words are in the `.Text` field of each content block that asserts to `anthropic.TextBlock`.

*If the result errored,* read the API error, which is nested two levels down at `r.Error.Error` and has a `Type` and a `Message`. A type of `"invalid_request_error"` means the request itself needs correcting before it is sent again. While reviewing such a request, compare it with what batches disallow. A batch request can't set `stream`, `speed`, `fallbacks` or `max_tokens: 0`, and async tools (the wait tool, or `status` on a `tool_result`) are unavailable.

*If the result expired,* resubmit that request.

*If the result was canceled,* the log line records its `CustomID`, which identifies the request that went unanswered.